Priya leads a small team whose private repository lives on Azure DevOps. She asked a colleague, Sam, to review her pull request. Claude Code is running a watch on it, meaning the ongoing work that Claude does on a pull request after `/ship`'s review or after someone types `/steward`. Claude handles other feedback but passes over everything Sam writes, so Priya has been copying his remarks into the prompt by hand.

Copying isn't the fix. When Claude skips a reviewer's comments in a private repository on Azure DevOps or bitbucket.org, the remedy is to allow that reviewer, so Priya allows Sam.

One exception matters: a session with a limited watch, such as one using a Claude API key or Amazon Bedrock, doesn't support adding a reviewer.